# How directory sync assigns seat tiers and roles in Claude for Government

Claude for Government can take its membership from an agency's directory through directory sync (SCIM). Admins map directory groups to seat tiers, which determine the models a member may use and the spend limit that applies. Provisioning rules tie directory groups to organizations in the tenant. Four changes from September and October 2026 affected how these assignments resolve.

**Membership in several groups.** Release 2026.10.23.2 made the sync follow the directory group order when it chooses a seat tier. A member who belongs to more than one mapped group gets the tier of the highest group. Some members could change seat tier as a result of this release.

**Moving between organizations.** Release 2026.10.21.2 allowed existing members to move to the organization named by their provisioning rule without signing in first. The move has side effects: the member is signed out, and both their role and their seat tier are reset.

**Leaving a group.** Release 2026.09.29.1 covered the member who drops out of a group mapped to a self-managed seat tier that has no seat limit. That member keeps the tier until the mapping of another group or an admin moves them. The rule was stated only for self-managed tiers without a seat limit.

**The Primary Owner role.** The same release, 2026.09.29.1, gave tenant administrators the ability to grant and remove the Primary Owner role. The ability applies to an organization that doesn't manage its own billing account.